**Typing `y` or `n` to answer Claude Code**

Four typed replies answer a yes-or-no question when Claude Code asks for one in text: `y`, `n`, `yes` and `no`, each followed by Enter. This typed answer takes the place of the two-option menu. You meet it in screen reader mode, which you can turn on for a single Claude Code session by running `claude --ax-screen-reader`.